**I'm new to Zoom's Electron Meeting SDK and I'm browsing the Zoom plugin in anthropics/knowledge-work-plugins. Which module files deal with getting started and signing in?**

Look at the group called "Bootstrap and auth", which comes first in the Electron Meeting SDK module map of the partner-built Zoom plugin for Claude. The module map is the plugin's grouped list of reference files for Zoom Electron SDK modules. Three modules belong to this group: `zoom_electron_sdk`, `zoom_auth` and `zoom_meeting`. Each appears as a file name following the pattern `module-<name>.md`:

- `module-zoom_electron_sdk.md`
- `module-zoom_auth.md`
- `module-zoom_meeting.md`

Note that `zoom_meeting` itself sits here, while modules such as `zoom_meeting_audio` and `zoom_meeting_video` are placed in a different group, "Core meeting controls".